**A whole wall of red in Test setup, but I followed every step. How?**

*The top message starts "Anthropic could not assume the verify role", and the rest say a role "must have the setup template's trust policy".*

That pattern is a known one for Enterprise Frontier Safeguards (EFS, in beta) customer-owned storage on Amazon S3, and it can appear even when you created the bucket and roles exactly as described. Begin with the names of your IAM roles. Fixed names such as `anthropic-efs-ingest` on a bucket that has never passed **Test setup** point to an earlier setup file.

Don't confuse it with a message that Anthropic couldn't run the test. For that one, run the test again in a few minutes, and tell your Anthropic account team if it keeps coming back.